# Decision Guide: Is Fast Mode the Right Latency Lever?

Fast mode on the Claude API is requested through the `speed` field. The same model runs with faster output at a higher price, so what is spent is dollars and not capability. For that reason it comes first among the latency tradeoffs.

**Is the wait caused by writing output?** Claude models write tokens one at a time, thinking included. Output-writing time can be cut by writing faster or by writing less.

**Have the changes that add no cost been tried?** An output shape (a specified response format) and a lower effort level both reduce output tokens and shorten the same part of the wait. They need validating on an eval, a scored set of test tasks, just as fast mode does. Record what they achieve alone and show it beside the fast mode result.

**Does fast mode fit the request?** Read the current fast mode documentation for three things:

- what it speeds up
- what the price multiplier applies to
- what it cannot be combined with

**What happens at the rate limit?** Look up how fast mode is rate-limited, and whether fast and standard speed share cached prompt prefixes. If the two do not share them, a fallback to standard speed after a 429 response also starts from a cold cache. Plan the 429 handling before launch.

**Does it help this workload?** Measure it on your own tasks, and count its added cost against your cost limit.

Choose fast mode when it is compatible with the request, the measured gain is worth having beyond the no-cost changes, and the price fits the limit.